**Finding and quoting GitHub IDs for Anthropic workload identity federation**

Running `gh api repos/OWNER/REPO --jq '.id, .owner.id'` outputs two values: the ID of a GitHub repository and the ID of its owner. A federation rule in the Claude Admin API compares claims as strings, which means these values are written in quotes rather than as bare numbers. They fill `repository_id` and `repository_owner_id` in the `match` passed to the Python SDK's `client.beta.organization.federation.rules.create`:

```python
match={"audience": "https://api.anthropic.com",
       "claims": {"repository_id": "<repo-id>", "repository_owner_id": "<owner-id>",
                  "ref": "refs/heads/main", "event_name": "push"}},
```